Three platform names point to AWS, yet they do not list the same APIs for classifier refusals (requests that a safety check declines). Amazon Bedrock and Amazon Bedrock (bedrock-runtime) show the Messages API and nothing else, which is also true of Microsoft Foundry and Claude Models on Google Cloud. The remaining AWS name adds a second API, Managed Agents, in beta. Leaving aside the Claude API itself, the one platform with that Managed Agents listing is Claude Platform on AWS.